Suppose a caller passes `None` explicitly to a parameter whose type excludes `None`. In Anthropic's Python SDK (anthropics/anthropic-sdk-python), code is not meant to treat that silently as "unset", because callers are assumed to run a type checker and the types already forbid the value. The same assumption rules out sprinkling runtime checks everywhere. Security-sensitive values are the exception: these get explicit validation, and unknown ones are rejected. The repository's CLAUDE.md files the error under the heading "Working around a missing type checker".